When a Claude Enterprise member on usage-based billing approaches their spend limit, they get a notification. After the limit is actually reached, they have the option to ask for a larger amount, and that ask is routed to the admin (an Owner or Primary Owner) who manages spend controls. The feature behind this flow is named spend limit increase requests, and it is how a paused member seeks more room.